**I want to approve subagent reports before they go back to the main conversation, so my hook returns "ask". In auto mode nothing ever pops up. Why?**

A subagent's report is delivered by the `SubagentHandback` tool, and in Claude Code's auto mode a `PreToolUse` hook's `"ask"` doesn't hold that call. No permission prompt is displayed for it, and the call goes ahead even when the auto mode classifier objects.

To stop it, have the hook return `"deny"`:

```json
{
  "hookSpecificOutput": {
    "hookEventName": "PreToolUse",
    "permissionDecision": "deny"
  }
}
```

After a denial, Claude Code tells the subagent to call the tool again, up to three times, so expect repeated attempts.